**Self-check: five questions on operating an MCP tunnel in Claude Enterprise**

These questions assume that the setup component of the tunnel stack created the certificates.

**1. Which credential has the shortest lifetime, and which has the longest?**
The setup token is shortest, at 1 or 7 days. The certificate authority (CA) is longest, at 5 years. In between are the server certificate, at 90 days, and the connect token, at 90, 180, or 365 days.

**2. A 7-day setup token expired last night. Will tool calls fail today?**
Not for that reason. An install that is already running has no need for the setup token.

**3. Which expiries do break requests?**
Three of them: the connect token, the server certificate and the CA. Any one of these lapsing makes requests through the tunnel fail.

**4. How does the setup component add its CA, and what must your own code send to use the same interface?**
It uses Anthropic's tunnel certificate API, which is in beta. Code that calls this API with a setup token has to include a required header:

```
anthropic-beta: mcp-tunnels-2026-06-22
```

**5. Two clusters each run two pods of the tunnel stack for the same tunnel. Is that a sound steady state?**
No. Each pod or host running the stack counts as a tunnel client, so this is four. The limit is 4 at a time, and a change can add one more, so run three at most across all clusters and hosts. A client above the limit may connect initially and be refused on a later reconnection.